`certificate signed by unknown authority` is the cause in the log when a developer at a regional bus operator tries to link the timetable editor to Claude. The first instinct is to generate yet another credential and retry.

When the setup component of an MCP tunnel in Claude Enterprise fails with this message, the fix lies in the forward proxy configuration, meaning the proxy that outbound connections go through. Open Anthropic's forward proxy page for MCP tunnels and follow it from "Choose what the forward proxy inspects". On reaching **Continue the deployment**, pick the case for a failed setup.

On Helm, with the install name `mcp-tunnel`, this command shows the message after `init failed`:

```bash
kubectl -n mcp-tunnel logs job/mcp-tunnel-setup
```

An install under another name uses that name in place of `mcp-tunnel`.